**Base Recipe and Variations: Uploading to the Claude Files API from Java**

Most upload code for the Claude Files API is one small program with a line or two changed. The base version needs the Claude Java SDK at 2.56.0 or later, an existing `client`, and no beta header.

```java
import com.anthropic.models.files.FileMetadata;
import com.anthropic.models.files.FileUploadParams;
import com.anthropic.models.messages.DocumentBlockParam;
import java.nio.file.Paths;

FileMetadata meta = client.files().upload(
    FileUploadParams.builder()
        .file(Paths.get("/path/to/doc.pdf"))
        .build());

DocumentBlockParam doc = DocumentBlockParam.builder()
    .fileSource(meta.id())
    .build();
```

Its four imports cover the upload result, the upload request, the document block that a message uses to refer to the PDF, and the standard Java class that builds the path.

**Variation 1: the content is already in memory.** Swap the path for a byte array, as in `.file(pdfBytes)` where `pdfBytes` is a `byte[]`.

**Variation 2: the content is still flowing in.** Pass an `InputStream` to `.file(...)`. In both variations this snippet no longer uses `Paths`.

**Variation 3: report the expiry.** Print it after the upload:

```java
System.out.println(meta.id() + " " + meta.expiresAt());
```

For the base recipe the `Optional` is empty, because no `expiresInSeconds` value was supplied and the file has no expiry. Where an expiry is set, it is no guarantee of deletion.

**One ingredient to leave out.** Do not add `files-api-2025-04-14`. Requests sent with that old beta header get the expiry value back only when an expiry exists, so code that reads `expiresAt()` should stay on plain `client.files()`.